**Running two separate reviewers on the dependency map in the Claude Code Migration Kit must double the review cost, right? Why does the kit accept that?**

Yes, and the prompt `prompts/01-dependency-map.md` says so itself: "Two contexts cost double and are the point." Its justification comes from the kit's dogfood experience, and it cites RUN-NOTES for it. According to the prompt, the catches in the dogfood map and inventory came from adversarial review, not from first drafts. The two skeptic reviewers therefore run in parallel with separate contexts and disjoint samples, and half of each 20-file sample is chosen adversarially.